**Would `notexample.com` slip past the sample allowlist for Claude's browser toolset, since it ends in `example.com`?**

It wouldn't. The example check for the browser toolset (beta in Anthropic's Python and TypeScript SDKs) requires either an exact match or a dot before the listed name:

```python
ALLOWED_HOSTS = ("example.com", "iana.org")
listed = any(host == name or host.endswith(f".{name}") for name in ALLOWED_HOSTS)
return parts.scheme in ("http", "https") and listed
```

Here `parts` is the parsed URL and `host` its hostname. `notexample.com` neither equals a listed name nor ends with `.example.com`, so it is refused, whereas `shop.example.com` passes. The scheme must also be `http` or `https`, which rules out `ftp://example.com`. One value skips these tests: `about:blank`, in any letter case, is allowed first. Anthropic labels this allowlist an example, not a production policy.